For the Claude 4 Invite Sweepstakes, a 2025 promotion in which Claude.ai users earned entries by sharing a unique referral link, the Official Rules named two kinds of entrant data. Anthropic used each entrant's email address and referral link information to administer the contest. That use was to take place as set forth in Anthropic's Privacy Policy.